`README.md` is a file that a Claude plugin needs in its plugin folder when it is submitted to Anthropic's directory. It must contain at least 40 words. Words inside code blocks are excluded from that count, so a README made up mostly of code samples still needs 40 words written outside those blocks to meet the minimum.